Caleb is designing an internal page where support leads watch agent jobs. He guessed at state names such as "pending" and "done" for the colored badges, and none of them match what the API sends.

A Managed Agents session on Amazon Bedrock (beta) reports its current state in the `status` field, which takes one of four values:

- `"rescheduling"`
- `"running"`
- `"idle"`
- `"terminated"`

Caleb should map his badges to these exact strings. The field is part of the session object that Create Session (`POST /anthropic/v1/sessions`) returns. In the documented example response, a newly created session shows `"status": "idle"`, even though its request included a first message in `initial_events`. Archiving is not one of the four values: it is recorded in a separate field, `archived_at`, which holds the time the session was archived and is null if it has not been.